# `mcpWriteToolsAlwaysAllowEnabled` and plugin server tools

`mcpWriteToolsAlwaysAllowEnabled` set to `false` in Claude Desktop on 3P affects plugin MCP server tools that the server doesn't mark as read-only. For those tools, the approval prompt no longer offers **Allow for all tasks**, the button that saves a lasting approval, and Claude doesn't use approvals saved earlier. Scheduled runs are the exception: they continue to use the saved approvals.